**Q: I'm browsing Anthropic's anthropics/financial-services repository on GitHub. Is there anything in it for putting together a deck on a company's rivals?**

A: Yes. The Market Researcher agent plugin in that repository includes a skill named `competitive-analysis`, a set of written instructions that Claude follows for this kind of work. Its file is at `plugins/agent-plugins/market-researcher/skills/competitive-analysis/SKILL.md`. The skill describes itself as a framework for building competitive landscape decks, and it covers four things: market positioning, competitor deep-dives, comparative analysis and strategic synthesis. As with everything in the repository, the resulting deck is draft analyst work product for a qualified professional to review, and it is not investment advice.